`ZoomVideoSDKShareStatus_Stop` is the share status on which a Zoom Video SDK app for Windows should unsubscribe from a share. In the `onUserShareStatusChanged` example from the Zoom plugin in Anthropic's knowledge-work-plugins repository, the app gets the share canvas from the callback's `pShareAction`, checks that it is not null, and calls `unSubscribeWithView` with the share window handle.

```cpp
else if (status == ZoomVideoSDKShareStatus_Stop) {
    // Unsubscribe when share stops
    IZoomVideoSDKCanvas* shareCanvas = pShareAction->getShareCanvas();
    if (shareCanvas) {
        shareCanvas->unSubscribeWithView(shareHwnd);
    }
}
```